Being cut off repeatedly while speaking to Claude can come from surrounding noise, which sometimes causes false interruptions, so a quieter location may fix it. Pausing less between one thought and the next is another thing to try. If you would rather decide for yourself when Claude is listening, hold a button as you speak and let go at the end. That option within Claude's voice mode is called push-to-talk mode.